**Q: Getting `RuntimeError: ANALYST_ENV_ID not set` when I start the Cookbook Slack bot. What did I skip?**

Most likely the prerequisite notebook. The Claude Cookbook Slack data analyst bot (Python, Claude Managed Agents) wraps an agent that comes from `data_analyst_agent.ipynb`, and that notebook must run first. It saves three values to `.env`: `ANALYST_ENV_ID` for the environment, and `ANALYST_AGENT_ID` and `ANALYST_AGENT_VERSION` for the agent.

The bot's setup code checks all three and stops at the first one that is missing:

```python
for key in ("ANALYST_ENV_ID", "ANALYST_AGENT_ID", "ANALYST_AGENT_VERSION"):
    if not os.environ.get(key):
        raise RuntimeError(f"{key} not set. Run data_analyst_agent.ipynb first.")
```

Run that notebook, confirm the three keys are in `.env`, and then rerun the bot's setup cell, which loads the file with `load_dotenv(override=True)`.